# The Messages API and What Claude Can Do Through It

On Anthropic's Claude Platform, the Messages API is how developers access Claude's frontier models to build, as Anthropic puts it, "with full control and customization." Its listed capabilities can be grouped by purpose.

**Taking action.** Tool use allows Claude to interact with hundreds of external tools and APIs, which widens the range of tasks it can perform. Some applications have no API at all, and computer use addresses those: Claude sees and operates a browser or desktop to automate the work. A third capability, code execution, runs Python code, creates visualizations and analyzes data in API calls.

**Drawing on outside material.** Files lets a developer upload documents and reference them across conversations. Web search and fetch bring current data from the web into Claude. Citations ground a response in source documents.

**Shaping the reply.** Structured outputs ensure that Claude's responses conform to a JSON schema that the developer supplies.

Consider an analyst's assistant as an illustration. A developer could upload quarterly reports with Files, have Claude analyze the figures with code execution, add recent information through web search and fetch, and use Citations to ground the written summary in the reports. If one required system offered only a desktop interface and no API, computer use would be the capability intended for it, whereas a system with an API would be reached through tool use.